Two routes are permitted for building a connection to a small business owner's tool: Zapier, or a scheduled export if Zapier does not have that tool. Finding well-documented vendor API docs does not add a third route. Such an API only informs what Claude tells the owner about what is technically possible. The rule belongs to the build-connector skill of Anthropic's small-business plugin, and its `discovery.md` file repeats it as a reminder when describing how to report findings.